**When an external plugin entry counts as non-strict**

Leaving `strict` out of a Claude plugin marketplace entry, or setting it to null, does not make the entry non-strict; both cases are handled as strict. Only an explicit setting produces `false`. This rule governs the `strict` member of the `{name, source, strict}` objects listed in a JSON array that the `validate-plugins` GitHub action in anthropics/claude-plugins-community publishes under the output name `changed-external`.